The new "warehouse-north" channel exists in Slack, yet a sporting goods distributor's script can't find any ID for it when it tries to give Claude the inventory tools there. The developer had assumed that granting the tools would also switch Claude on in the channel.

It doesn't work that way. The inventory tools are a Claude Tag Bundle, a named set of access, and attaching a Bundle never sets a channel up. Only Slack channels and workspaces that are already set up in Claude Tag have an ID in the Claude Tag API, so those are the only places where a Bundle can be attached.

The order is fixed: the channel gets set up first, then the script finds its `slch_` ID (which isn't Slack's own ID) and attaches the Bundle. The Claude Tag API is in beta and available to Claude Enterprise organizations only.